**I'm writing up eval results for our Claude app after a model migration. My draft leads with percentage changes in speed and cost. Anything wrong with that order?**

Flip it. Report side-channel metrics such as latency, cost and token counts as absolute numbers first, for example "19.8 s/turn, $0.031/call, 480 output tokens," and only afterwards add the relative change, such as "33% faster than baseline." The absolute value is what people will feel once the app is in production. A percentage by itself hides the scale: a reader who sees only "33% faster" can't tell whether a turn takes about 2 s or about 20 s, and those are very different experiences for someone waiting on a reply.